"Bolta for Social Media checks", a plugin in the Claude plugin marketplace on claude.com, carries a short installation note in its listing: "Install next to bolta." The note comes right after the plugin's description, which says Claude shows what will happen and waits for a yes before anything public, approved, turned down or final in Bolta. According to that listing, the checks plugin is meant to sit alongside bolta.